**Design review: keys for a claude.ai project tagging job**

*Proposal.* A nightly job lists claude.ai projects and sets tags on them through the project tag endpoints. It would use a single key that both calls List projects in the Compliance API and writes tags, and it would reuse that key for three Claude organizations linked under one parent organization.

*Comment 1: split the scopes.* List projects requires the Compliance API to be turned on and the `read:compliance_user_data` scope. Whoever holds a key with that scope can read every chat, file, and project in the organization. Put the scope on its own key, and leave it off the key that sets project tags.

*Comment 2: check that the job needs the full list.* List projects earns its place when you must reach every project, because it includes deleted classic projects and projects nobody has used, each with its ID in `id`. If the job only tags projects in active use, the Claude Enterprise Analytics API is enough. With that API turned on and the `read:analytics` scope, Get Chat Project Usage returns classic projects that had chat activity in the requested period, and `GET /v1/organizations/analytics/projects` returns active projects in the new projects experience. The field to read is `project_id`, so switching sources also changes the field name the job parses.

*Comment 3: one Admin API key won't cover three organizations.* For project tag requests, every Claude organization linked under a parent needs an Admin API key of its own. Store three keys and select the right one according to the organization that owns the project.

*Comment 4: the beta header is missing.* These endpoints are in beta, and their beta header is `ce-project-tags-2026-10-09`. Add it to the tag requests.